**Q: What exactly does srt re-enable on macOS so that `open` and `osascript` work?**

The relevant option in Anthropic Sandbox Runtime (srt) is `allowAppleEvents`. It re-enables sending Apple Events and Launch Services open requests, which `open`, `osascript` and URL-opening helpers require. It consists of two rules:

```
(allow appleevent-send)
(allow lsopen)
```

It also permits mach-lookups for three services: `com.apple.coreservices.appleevents`, `com.apple.CoreServices.coreservicesd` and `com.apple.coreservices.quarantine-resolver`.

With these allowed, a sandboxed command can launch arbitrary applications with no user prompt, and they run outside the sandbox entirely. Enable the option only when commands inside the sandbox genuinely need to open URLs or applications.